After prototyping a warehouse stock-query bot directly on the Claude API, a developer is told that production will run through Amazon Bedrock. She plans to copy the prototype's model name, `claude-fable-5`, into the new deployment settings unchanged.

That string is not the ID Amazon Bedrock uses for Claude Fable 5. Bedrock's IDs carry a prefix, and the prefix depends on which of the two Bedrock platforms is in use:

| Platform | Claude Fable 5 model ID |
| :-- | :-- |
| Amazon Bedrock | `anthropic.claude-fable-5` |
| Amazon Bedrock (bedrock-runtime) | `global.anthropic.claude-fable-5` |

She first confirms which one the operations team set up, then puts the matching ID in the settings. Claude Platform on AWS is a separate platform despite the shared AWS name, and there the ID stays the unprefixed `claude-fable-5`.